An account director at a staffing firm likes the idea of asking Claude about deals, but she doesn't want it editing records on day one, and she sees no reason for it to touch every object in the CRM.

With the Claude Tag Salesforce connector, that boundary is drawn in Salesforce. Claude connects through a connected app whose run-as user is a dedicated integration user. The Salesforce admin assigns that user a Permission Set scoped to the objects and fields Claude should reach, such as opportunities and accounts for this team. Read-only access is the recommended place to begin, which matches what the director asked for. Claude writes to CRM records only if write access is granted, so the firm can begin with lookups and decide about updates afterward.